A florist's nephew is building a small shop assistant in Python and wants it to tell customers the current time so they know whether same-day delivery is still open. He gave Claude a description of a clock function, asked the question, and waited for an answer that never came. The reply contained only a request to call the function.

That is how tool use works in the Claude API. Claude asks for a tool call, but it does not run the function. His own application has to execute it and then send the output back in a follow-up request. Once Claude receives that output, it writes a final message that folds the result into a natural reply for the customer. The loop is therefore request, execute, return, answer, and the two middle steps belong to his code.